**Q: I'm writing a parser. What top-level keys come back when retrieving a Claude API telemetry destination?**

**A:** The example 200 response for `GET /v1/organizations/telemetry_destinations/{destination_id}` shows eleven top-level fields:

- `id`
- `created_at`
- `delivery_health`
- `display_name`
- `endpoint_url`
- `header_names`
- `state`
- `traces`
- `type`
- `updated_at`
- `workspaces`

The `type` field has the value `"telemetry_destination"`. In that example, `delivery_health`, `state`, `traces`, and `workspaces` are nested objects, `header_names` is an array, and the two timestamps look like `"2019-12-27T18:11:19.117Z"`. Together they make up the `TelemetryDestination` object, which describes an OpenTelemetry destination belonging to your organization.